**Q: For the "your own CA" option on a Claude Enterprise MCP tunnel, can I just use our company CA?**

Keep the company certificate authority (CA) out of the deployment. Anyone who can read `data/` (Docker Compose) or the namespace's Secrets (Kubernetes) can read the CA key. Create a CA for this tunnel only, in a new, empty directory:

```bash
(umask 077; openssl req -x509 -newkey ec -pkeyopt ec_paramgen_curve:secp384r1 \
  -pkeyopt ec_param_enc:named_curve -nodes -sha384 -days 1825 -keyout ca.key -out ca.crt \
  -config <(printf '%s\n' '[req]' prompt=no distinguished_name=dn x509_extensions=ca \
    '[dn]' 'CN=MCP Tunnel CA' '[ca]' basicConstraints=critical,CA:TRUE,pathlen:0 \
    keyUsage=critical,keyCertSign,cRLSign subjectKeyIdentifier=hash))
```

The command uses an EC secp384r1 key with SHA-384 and produces `ca.crt` and `ca.key`. This CA lasts 5 years (1825 days), and you replace it more than 90 days before it expires.